A browser-automation product that fills out supplier order forms switches its working model to Claude Sonnet 5.6 (`claude-sonnet-5-6`), described as the best combination of speed and intelligence. Its configuration still has Claude Opus 4.8 giving strategic guidance, and requests now fail with a `400 invalid_request_error`.

The product relies on the advisor tool (beta on the Claude API), which pairs an executor model with an advisor model it consults mid-generation. Sonnet 5.6 as executor refuses Claude Opus 4.8, Opus 4.7 and Sonnet 5.5 as advisors. It accepts ten models:

- Claude Mythos 5.2, 5.1 and 5
- Claude Fable 5.2, 5.1 and 5
- Claude Opus 5.6, 5.5 and 5
- Claude Sonnet 5.6 itself

Updating the advisor in the Python tool definition repairs the pair:

```python
tools = [
    {
        "type": "advisor_20260301",
        "name": "advisor",
        "model": "claude-opus-5-5",
    }
]
```